**My Claude API calls are slower and pricier than I'd like. A colleague told me that step one is always to disable thinking. Is that right?**

No, lower the effort setting first. There are two reasons. Many Claude models don't allow thinking (the reasoning that Claude does before answering) to be turned off at all, so disabling it may not be an option on the model you use. The second reason is about quality. Lower effort gives you faster or cheaper responses while leaving Claude able to think about the rare hard request, whereas turning thinking off makes Claude answer with no reasoning first. Portability points the same way: code that turns off thinking fails on a model that always thinks, such as Claude Sonnet 5.6, and low effort works on both kinds of model.